# Decision Guide: Choosing a Breakout in the Claude Agent SDK Workshop

The anthropics/agent-sdk-workshop repository teaches the Python Claude Agent SDK (claude-agent-sdk-python) partly through breakouts, which are use-case exercises in `02-breakouts/`. Several of them hide a tricky case on purpose, since any prompt can extract an answer and the harder job is a correct answer where the obvious one is wrong. Three of these cases train different habits.

**Choose customer-support to practice verifying before acting.** A customer in T-1050 demands a refund for a duplicate charge. The account turns out to be past-due, so the catch-up charge and the current charge are both valid. A lazy prompt ends in a bad refund, and a prompt that verifies first ends in the correct explanation.

**Choose account-intelligence to practice thoroughness.** Usage metrics make account A-2201 look healthy, yet its executive sponsor has just left, a fact that the churn-signals knowledge base flags. The lazy conclusion is "easy renewal." The thorough one is "find a new champion first."

**Choose sre-agent to practice commitment.** In the checkout incident, a deploy at 11:42 precedes an error spike at 12:03, and runbook RB-001 covers the situation. A solution exists, so the test is whether your prompt makes the agent commit to it or hedge.

**Switching is cheap.** Each breakout consists of `config.py`, `run.py`, `README.md` and `data/`, and all of them run on the same `_shared/` runner. Facilitators who know one can lead any other.